Kenji is writing a progress tracker for a research agent, and he has hand-typed interfaces for the inputs and outputs of the tools that create, read, update and list tasks. He would prefer official definitions to his own copies.

The Claude Agent SDK for TypeScript has exported them since version 0.2.141. That release made eight types for the Task tools (`TaskCreate`, `TaskGet`, `TaskUpdate`, `TaskList`) available from `@anthropic-ai/claude-agent-sdk/sdk-tools`:

```ts
import type {
  TaskCreateInput, TaskCreateOutput,
  TaskGetInput, TaskGetOutput,
  TaskUpdateInput, TaskUpdateOutput,
  TaskListInput, TaskListOutput,
} from "@anthropic-ai/claude-agent-sdk/sdk-tools";
```

The same release included these types in the `ToolInputSchemas` and `ToolOutputSchemas` unions, so code typed against those unions covers the Task tools as well. On 0.2.141 or later, Kenji can delete his own interfaces and import these.